**Chain-of-thought prompt: the Engineering department test**

The chain-of-thought prompt in the Claude Cookbook guide "Text to SQL with Claude" (September 23, 2024), whose Python notebook sets `MODEL_NAME = "claude-sonnet-5-5"`, was tested with the question "What are the names and hire dates of employees in the Engineering department, ordered by their salary?" The prompt asks for reasoning before SQL. Claude listed its steps: join `employees` and `departments`, match `employees.department_id` with `departments.id`, filter on the department name, select names and hire dates, and sort by salary. It then produced this query:

```sql
SELECT e.name, e.hire_date
FROM employees e
JOIN departments d ON e.department_id = d.id
WHERE d.name = 'Engineering'
ORDER BY e.salary;
```